Two colleagues at a marketing agency disagree about how a copywriter got into a Claude Design project. One thinks the project's link was opened up; the other thinks the copywriter was added by name. Their administrator wants evidence for either story.

The Claude Compliance API keeps these two routes apart in its activity feed, which is read with `GET /v1/compliance/activities`. A change to link-sharing settings, meaning who the project's link works for and what people opening it through the link may do, is recorded as `design_project_sharing_updated`. Individual access is reported separately: `design_project_member_added` when a member is granted access, `design_project_member_removed` when it is revoked, and `design_project_member_role_updated` when the member's role changes.

```http
GET /v1/compliance/activities?activity_types[]=design_project_sharing_updated&activity_types[]=design_project_member_added
```

Filtering on the sharing type alone would miss any grant made to a named member.